The **Google Drive** button on a file's card in Claude Desktop on 3P lets a user upload that file to Google Drive. An administrator can take this away in the Drive server's entry in `managedMcpServers`. The entry's `toolPolicy` sets each tool to `allow`, `ask`, or `blocked`, and blocking `create_file` stops uploads from the button:

```json
"toolPolicy": { "create_file": "blocked" }
```